Reading a Claude Messages API stream backward from its end shows how the sequence is built. The closing event is `message_stop`. Ahead of it sits at least one `message_delta`, which describes top-level changes to the final `Message` object. Earlier still are the content blocks, each bracketed by `content_block_start` and `content_block_stop`, with any number of `content_block_delta` events between those two. At the very front, a `Message` object with still-empty `content` arrives in `message_start`.